A sales analyst types a workflow address into his company's assistant, and it reports "not found" because the address is missing from the catalog. Omar, who maintains the assistant, suspects the catalog check is the wrong test.

He is right under the Skills extension of the Model Context Protocol (MCP), `io.modelcontextprotocol/skills`. A skill, which is a directory with a `SKILL.md` file and optional supporting files, can be loaded from a known URI without listing anything. A skill absent from `skills/list` may still exist, because servers are allowed to return partial or empty listings.

The reliable test is calling `skills/get` with the URI. If the server serves that skill, an entry comes back. If the URI is unknown, the server returns error `-32602` (Invalid params) and loading stops. Omar should report a missing skill on that error instead of on the catalog's contents.